**Messages API support for threads**

The Messages API is the Claude Platform API that supports message threads, which are conversations kept briefly on the server so that later turns send only new messages. Its support status is beta, and this is true on every model, from `claude-opus-5-6` to `claude-haiku-4-5-20251001`. Neighboring features do not accept the `thread` parameter: a Message Batches item that includes it ends with an `invalid_request_error` in the batch results, and a token counting request that includes it returns a 400 error.